Example review and example generation are two jobs Claude can do for a developer who is building a few-shot prompt, meaning a prompt that guides output with samples. In review, Claude evaluates the initial set for relevance (how closely it mirrors the use case) and diversity (whether it varies and covers edge cases). In generation, Claude writes additional examples based on that set. Both options apply to current Claude models, including Claude 4.6 and later models and Claude Haiku 4.5.